So that later requests from the same MCP client can use metadata it has already retrieved, an authorization server keeps a cached copy of the JSON fetched from the client's HTTPS `client_id` URL. HTTP cache headers govern that cache, with 24 hours as the recommended maximum. This caching step closes the Client ID Metadata Document flow described in SEP-991, a Model Context Protocol (MCP) proposal dated 2025-07-07.